Every Friday, a program manager at a construction company collects news from five project leads and turns it into something the executives can read. He wants help producing that summary. In the Operations plugin from Anthropic's anthropics/knowledge-work-plugins repository, one slash command generates a status report for leadership:

```
/status-report
```

The report contains project updates, KPIs, risks and action items. Its input can arrive in two ways. Claude pulls updates from the manager's connected tools, or it asks him for input, and then it generates a polished status report with KPIs, risks and next steps.

With nothing connected, he provides the updates manually and the command still works. A project tracker, chat and calendar are the MCP connections that "supercharge" status reports.